**The folder is remembered but the variable is gone**

Ingrid, a QA engineer, watches her test agent run `cd services/api` and `export APP_ENV=staging`. Two turns later `npm test` runs in the right folder, but `APP_ENV` is empty. She suspects a bug in her session handling.

Her code is fine, because the built-in `Bash` tool in the TypeScript Agent SDK treats the two kinds of state differently. The working directory persists between commands, including commands run in later turns of a multi-turn session, although there are limits on which directory changes carry over. Shell state such as exported environment variables doesn't persist.

Ingrid therefore has the agent set the variable inside the same command that needs it, so that one call carries everything:

```typescript
import type { BashInput } from "@anthropic-ai/claude-agent-sdk/sdk-tools";

const run: BashInput = { command: "export APP_ENV=staging && npm test" };
```